**Q: Checking my understanding: with the Anthropic Terraform provider, a null `archived_at` on a listed environment just means it isn't archived, correct?**

Correct. In the `anthropic_beta_environments` data source of the Anthropic Terraform provider (public beta), `archived_at` is the timestamp of when the environment was archived, and it is null if the environment is not archived.

It is one of three time attributes on each entry of the `items` list. `created_at` records when the environment was created, and `updated_at` records when it was last updated. All three are read-only Strings in RFC 3339 timestamp format. The optional Boolean argument `include_archived` is what includes archived environments in the response.